Route briefings for a long-distance cycling planner need many lookups: road closures, ferry times, campsites. In live calls, Claude's research often stops partway with `stop_reason: "pause_turn"`. Riders receive the briefings by email the next day, so nothing is urgent.

Submitting them through the Message Batches API gives each turn more room. Server tools like web search and web fetch run in a server-side agentic loop. A batch request has no open connection to maintain, so its loop can go through more iterations in a turn than a synchronous Messages API request can before pausing.

More room does not remove the pause. A batch result can still arrive with `pause_turn`, and that value means the turn did not complete. The planner should read `stop_reason` in each result's `message` before emailing a briefing, and continue any paused turn in a follow-up request.